**Q: I'm building an MCP server whose tool renders floor plans as pictures. Where would those show up in the API response, if anywhere?**

They appear in the `mcp_tool_result` block, provided you opt in. Anthropic launched images from MCP tools in beta for the MCP connector on December 18, 2026, and the feature is enabled with this beta header:

```
mcp-client-2026-11-21
```

With the header on your request, two things happen. Claude receives the images that the tool returns, and the response includes those images in the `mcp_tool_result` block, where your code can read them.